**`compaction={"type": "summarize"}` on the Claude API (beta)**

The `compaction` parameter set to `{"type": "summarize"}` makes a Claude API request return a summary of the conversation it carries. This is compaction on demand: a request of its own, distinct from the conversation's regular turns, that contains the messages to be condensed. It needs the `compact-2026-09-04` beta and is sent in Python through `client.beta.messages.create`. Here `request` holds the conversation's parameters, including its `messages`.

```python
summary = client.beta.messages.create(
    **request,
    betas=["compact-2026-09-04"],
    compaction={"type": "summarize"},
)
```